A bank's technology buyer approved Claude Sonnet 4.5 for his analysts a few months ago and now wonders whether a newer model is worth another review. Anthropic gave a direct comparison on February 5, 2026. On its internal Real-World Finance evaluation, which covers roughly 50 investment and financial analysis use cases across spreadsheets, slide decks and word documents, Claude Opus 4.6 improved by over 23 percentage points on Claude Sonnet 4.5. Anthropic described Sonnet 4.5 as its state-of-the-art model just a few months earlier. The gap is stated in percentage points, and it comes from Anthropic's own evaluation, scored with rubrics and preferences on finance knowledge, task completeness and accuracy, and presentation quality.